**Q: I've spent years tracking regulation and compiling reports for executives. What did Claude Cowork change in that routine work for Anthropic's legal team?**

Anthropic reported two changes in its guide "How teams at Anthropic use Claude Cowork." Regulatory monitoring across dozens of jurisdictions shifted from reading everything and hoping to catch what matters to reading what Claude flagged and deciding. The team reads what is material instead of triaging the full feed.

The second change concerns the biweekly legal updates for the executive team. Compiling them used to take the better part of a day. The guide says they now take a fraction of that, because Claude synthesizes intake tickets, Slack threads and matter status before anyone opens a document.